What can still be learned about a file after it has been deleted? In Anthropic's Compliance API the content cannot be retrieved, because deletion removes it. The record of activity around the file survives, however, and stays available for the 6-year retention window. The place that holds those surviving records is the Activity Feed.